**Test connection for gcloud sign-in, credentials files and helper scripts**

**Test connection** checks the settings in the in-app configuration window of Claude Desktop on 3P (19.9903.0 or later). With Claude Models on Google Cloud (Anthropic managed), the Claude API operated by Anthropic and billed through Google Cloud, it works for three authentication methods: gcloud sign-in, a credentials file and a helper script. Click it after entering the connection and credential settings. Once the test passes, click **Apply Changes** and then **Save & Restart**. In-app Google sign-in is the exception that this button can't check.